To re-triage a litigation matter in Anthropic's claude-for-legal repository, counsel runs `/matter-update` with field changes, because the briefing skill only reads the records and writes nothing to them. Strategy also stays with counsel, who answers the questions that a briefing raises. Outcome prediction is excluded as well: the risk rating records a judgment and is not offered as a forecast. These three limits define what falls outside the `matter-briefing` skill of the litigation-legal plugin.